`stop_reason` is the Claude Messages API response field that drives a tool loop, the cycle of tool calls and follow-up requests. A value of `tool_use` means another request is called for, and `end_turn` means the loop is over. These two are not the only stop reasons that the API can return.

```json
"stop_reason": "tool_use"
```

```json
"stop_reason": "end_turn"
```